The founder of a language-tutoring app figures that the most powerful key should work everywhere. He hands Terraform an Admin API key to create his tutor agent on Claude Managed Agents, and it isn't accepted.

On the Claude API, the Anthropic Terraform provider's Managed Agents resources, such as `anthropic_beta_agent` and `anthropic_beta_vault` (both call beta APIs), don't accept an Admin API key. Three kinds of credential do work:

- A federation profile whose rule has the `workspace:developer` scope. No other scope works.
- A login with the default scopes.
- A Developer API key scoped to a workspace.

Signing in with `--scope org:admin` is a tempting second attempt, but that flag replaces the default scopes that these resources need. At his terminal he should log in with the defaults, or supply a workspace-scoped Developer API key for the tutoring workspace.